Oleksandr works at a media company that reaches Claude through Google Cloud, in the Anthropic managed setup. He has `gcloud` on his laptop and wants to see his workspace's environments, but he's unsure where the project and workspace belong in the request.

Both go in the URL. On Google Cloud (Anthropic managed), the beta List Environments method is called like this:

```bash
curl https://claude.googleapis.com/v1/projects/$ANTHROPIC_GOOGLE_CLOUD_PROJECT/locations/global/workspaces/$ANTHROPIC_GOOGLE_CLOUD_WORKSPACE_ID/invoke/v1/environments \
    -H 'anthropic-version: 2026-10-21' \
    -H 'anthropic-beta: managed-agents-2026-04-01' \
    -H "Authorization: Bearer $(gcloud auth application-default print-access-token)"
```

The host is `claude.googleapis.com`. The path names the project, the location `global` and the workspace ID, then ends with `/invoke/v1/environments`. The bearer token comes from `gcloud auth application-default print-access-token`, which the shell runs inline. The request also sends `anthropic-version: 2026-10-21` and the Managed Agents beta header value `managed-agents-2026-04-01`.